**Finding out why the new tunnel client didn't authenticate**

During a Docker Compose connect token switch for a Claude Enterprise MCP tunnel, the authentication check may print `at capacity` or print nothing twice in a row. Either result means the second tunnel client has to go, but learn the reason before deleting it. In the same shell, where `$NEW` is that client's container ID, view its output:

```bash
docker logs "$NEW"
```

With the cause noted, take the container away:

```bash
docker rm -f "$NEW"
```

This sequence is the step named **Remove the second tunnel client**.